How can Claude make an authenticated HTTPS call from Slack without being given the key? Claude issues the request, with `curl` for example, and the authentication is added for it: either the secret itself or an access token acquired using it. This is how a Claude Tag Bundle credential works. The protection has a limit, because Claude reads whatever the service returns, including a secret that the service includes in its reply. Only Claude Enterprise organizations can manage these credentials via the beta Claude Tag API.